Porting a Python prototype to Go, an engineer at a scooter rental firm can't find the `tools` option where the prototype handed over its battery-level lookup. A colleague suggests trying C# instead.

The class involved is `EnvironmentWorker`, which registers custom tool implementations (tools your own code runs) in a Claude Managed Agents (beta) self-hosted sandbox. Only three SDKs have it: Python, TypeScript and Go. Switching to C# would therefore lose the class altogether.

Go has the same factory under another name:

| SDK | Tool factory |
|---|---|
| Python | `tools` |
| TypeScript | `tools` |
| Go | `ToolsFunc` |

The engineer should pass the battery lookup through `ToolsFunc`, alongside the built-in toolset, and keep the tool's name the same as the `custom` entry declared on the agent.